Reusing one secret for everything has kept a podcast-transcript editor's admin scripts short. Its developer now plans to add storage setup for a broadcaster's own bucket and reaches for the credential that the script already uses to onboard customers.

That is the wrong credential for this job. With Enterprise Frontier Safeguards (EFS) on Claude Platform, Admin API calls that set up a customer's bucket use the credential for authenticating storage requests. For Amazon S3 it comes from "Authenticate your requests," and for Google Cloud Storage from "Authenticate your Cloud Storage requests." The credential for onboarding calls isn't the one to send.

The calls themselves are familiar. They are the Admin API steps for customer-owned storage, sent with the settings for a customer's bucket, most importantly `user_profile_id` on `POST /v1/organizations/external_storage`. The script therefore needs a second credential for its storage steps.